`DELETE /v1/messages/batches/{batch_id}` lets a developer end the storage of a finished message batch early. Claude's Message Batches API keeps batch request and response data for up to 29 days after creation, but that figure is a ceiling, and no waiting period stands between the end of processing and deletion.

```
DELETE /v1/messages/batches/{batch_id}
```

The one exception is a batch that is still in progress, which has to be canceled before it can be deleted.